The NDA (new drug application) research track, Step 2B.3c of the clinical-trial-protocol skill in Anthropic's anthropics/healthcare repository, applies to new chemical entities. It directs Claude to query Drugs@FDA and ClinicalTrials.gov for precedents matching the condition or the mechanism of action (MOA). Claude then extracts Phase 1/2/3 study designs for similar indications, safety database size requirements, the number of pivotal trials required, common primary and secondary endpoints for the indication, and special population studies covering pediatric, geriatric and renal/hepatic impairment groups.